Before a release, Fatima scans the open pull requests to see which ones are stalled on a teammate rather than on a running job. One check has been pending for hours, and she can't tell whether waiting longer will help.

In a repository that uses Claude Approvals, GitHub shows the difference. When Approvals is waiting for a person, GitHub lists the **Claude Approvals** check among its pending checks and marks it **Action required**. The check's title, the text beside its name, tells Fatima what the person has to do. **Waiting on human review from any person (1/2)** needs an approval, and **Claude's approval still stands; dismiss it** needs a review dismissed.

The exception is observe mode. There, the check isn't listed as pending with **Action required** for these cases, so Fatima can't rely on that mark.